Five of the six sign-in callbacks are written, and a freelancer finishing a Windows Zoom app skipped the last because she has no use for notification status. Now error C2259 ("cannot instantiate abstract class") names `IAuthServiceEvent::onNotificationServiceStatus` as abstract.

The method is Windows-only, yet it must be implemented on Windows. The Windows Meeting SDK guide in the partner-built Zoom plugin (anthropics/knowledge-work-plugins) says to add it in two places, each inside an `#if defined(WIN32)` block: a declaration with `override` in the header, and a definition in the .cpp file.

```cpp
// In .h file
#if defined(WIN32)
void onNotificationServiceStatus(SDKNotificationServiceStatus status, SDKNotificationServiceError error) override;
#endif

// In .cpp file
#if defined(WIN32)
void AuthServiceEventListener::onNotificationServiceStatus(SDKNotificationServiceStatus status, SDKNotificationServiceError error) {
    // Empty implementation is fine if you don't need this
}
#endif
```

Since she doesn't need the callback, she can leave the body empty.